A manuscript-editing service has Claude read a novel chapter by chapter through a tool, and the history keeps swelling. The team can't decide whether to shrink it when it hits a certain size or at the end of each part of the book, and someone proposes doing both.

The Claude SDK's tool runner (beta) offers two kinds of compaction for shortening a long conversation:

- **At a token threshold:** the API summarizes the conversation once it reaches a threshold that you can set. This is configured with a `compact_20260112` entry in `context_management`, on a runner created with the `compact-2026-01-12` beta.
- **On demand:** your code picks the moment, through a helper such as Python's `compact_before_next_turn()`, which needs a beta header.

Doing both isn't possible on one runner. While its `context_management` holds a `compact_20260112` entry, a runner can't compact on demand, so the team has to choose one kind for each runner.